**Decision guide: Docker Compose or the bare binary for a Claude apps gateway**

The Claude apps gateway, the single sign-on server for Claude Code that ships inside the `claude` binary, can run in a Docker Compose stack beside Postgres or directly as a process. The server runs only on the native Linux binary; macOS works for local development, and Windows isn't supported as a server platform.

**You already have a TLS-terminating ingress.** Skip Compose and start the binary:

```bash
claude gateway --config gateway.yaml
```

Set `public_url` to the ingress origin, and bind `listen` to a loopback or cluster-internal address.

**You are testing locally with Compose and no ingress.** Three adjustments make verification work:

- Set `public_url: http://localhost:8080` in `gateway.yaml` and restart the gateway, because the links used in the browser check are built from that value.
- Register `http://localhost:8080/oauth/callback` as a second redirect URI on the OAuth client in your identity provider.
- Use `http://localhost:8080` as the base URL in the two `curl` checks.

**What stays the same either way.** Watch stderr for the `claude gateway listening on` line. If the process exits before printing it, the final stderr line identifies the problem.

Once the gateway is listening, run three checks before giving the URL to any developer. Fetch the discovery document at `/.well-known/oauth-authorization-server`, send a POST to `/oauth/device_authorization`, and finish a browser sign-in using the link which that POST returns. Together they confirm that the gateway can authenticate a real user. Anyone running the `curl` checks from Windows PowerShell must call `curl.exe`, since PowerShell treats plain `curl` as an alias for `Invoke-WebRequest`, which rejects the flags.